**Q: I just started the Claude apps gateway for the first time and saw "waiting for migration lock". Did something break? How do I know it came up properly?**

That line is part of a normal start. On a fresh PostgreSQL database, the Claude apps gateway for Claude Code writes these to stderr, in order:

1. a `config.load` event with the config path and its `sha256`
2. the `waiting for migration lock` line
3. lines such as `migration 1 applied` through `migration 8 applied`
4. a startup banner
5. `claude gateway listening on http://0.0.0.0:8080`

The lock message matters only if it persists. In that case another replica may be migrating, so check `pg_locks` for key 6775156. If the process exits before the listening line, the last line of stderr names the problem.